**Keeping a slow tool eligible for async calls**

A developer who uses programmatic tool calling on the Claude Messages API may want a long test run to stay out of Claude's code, because code-made calls need a final result in about 4 minutes. The aim is for Claude to call the tool directly, since async tools then allow a running result first and the outcome afterward. Two tool definitions achieve that. One omits the `allowed_callers` field entirely, and the other includes this field:

```json
"allowed_callers": ["direct"]
```